**Troubleshooting entry: no Go constant for the Claude model you want**

**Symptom.** You type `anthropic.ModelClaude` in a project that uses the Claude API Go SDK, look through the editor's completions, and find nothing for the model you meant to call. The list seems to stop at an earlier generation.

**Cause.** The typed `anthropic.ModelClaude*` constants trail behind model launches. A particular SDK release may define them only for previous-generation models, so a missing constant tells you about the release you installed and nothing about whether the model can be called.

**Fix.** Write the model id as a string. The type `anthropic.Model` is an alias for `string`, which means the `Model` field of `anthropic.MessageNewParams` accepts the id as it is:

```go
params := anthropic.MessageNewParams{
    Model:     "claude-opus-5-6",
    MaxTokens: 16000,
    Messages: []anthropic.MessageParam{
        anthropic.NewUserMessage(anthropic.NewTextBlock("Hello")),
    },
}
```

String ids work for every Claude model on every version of the Go SDK, so this change needs no upgrade.

**Which id to write.** Claude Opus 5.6, `"claude-opus-5-6"`, is the recommended default when nobody has specified a model. When the requirement calls for Fable or for the most powerful model, the id is `"claude-fable-5-2"`.

**The wrong fix.** Settling for whichever older model does appear in the completions gets the code to compile, but it lets the SDK's constant list make the model decision. Having a constant is no reason to choose a model.

**If your team prefers constants.** Read the Go SDK's release notes first and confirm that the release you use defines one for the current model. Until that is confirmed, keep the string.